**Steadybit connector: experiment and template tools**

The Steadybit connector, which lets Claude work with a user's tenant on the Steadybit chaos engineering platform, includes seven tools whose names concern experiments and templates:

```
create_experiment
create_experiment_from_template
draft_experiment
get_experiment
run_experiment
get_template
list_templates
```

Five of these names refer to experiments, and three refer to templates, with `create_experiment_from_template` belonging to both groups.